Pyvar Portfolio Analytics shows "Verified" in the developer tier field of its Claude marketplace listing. The marketplace explains the label in these words: "Verified plugins come from developers whose identity Anthropic has verified." As defined there, the tier concerns the identity of the developer behind this plugin of 50 portfolio-analytics functions.